Some in-flight work ends when a Claude Code conversation is sent to a background session, meaning a session that runs without a terminal and shows up in the research-preview agent view. Work that cannot move there, such as a running monitor, stops, and any backgrounded subagent that owns the monitor goes down with it. Claude Code doesn't stop this work silently. Whenever such work is active, it first asks you to confirm, and the prompt it shows for that is titled `Background this session?`.